A Qt desktop client for Zoom on Linux has two layers in the design given by the partner-built Zoom plugin's SDK wrappers guide. The application is C++, draws its interface with Qt Widgets or QML, and handles events through signals/slots. It makes direct C++ calls down to the second layer, which takes care of video/audio processing and network communication: the native Zoom SDK library `libvideosdk.so`.